Between meeting notes, dense client documents and a tender due Friday, an account manager wonders which parts of her job other agencies hand to AI. Anthropic's case study lists what TRY, Norway's largest communications group, does with Claude Enterprise. In project management and client service, TRY uses Claude for meeting summaries and action item tracking, extracting key insights from complex client documents, translating technical information into clear client communications, and automating routine client communications. For proposal development and new business, TRY uses Claude for proposal writing assistance, RFP response optimization, competitive differentiation strategy, and budget justification and presentation. An RFP is a request for proposal, a client's invitation to bid for work. Her notes and documents fall under the first list, and Friday's tender falls under the second.